Limits and credentials is the area of MCP tunnels in Claude Enterprise that covers two kinds of bounds: how long each credential lasts, and the maximums that the feature sets. Tunnel credentials have defined lifetimes. As one example of expiry, the server certificate of a research preview tunnel marked "This is a beta tunnel" expires after 90 days, so its renewal on Helm or Docker Compose has to keep running until that tunnel is replaced.